**`stop_details.resumption`**

`stop_details.resumption` tells a Claude API client whether a turn can be resumed. With the Resumable Messages beta enabled, every response has `stop_details`. When resuming is possible, the `resumption` value has this shape:

```json
{"type": "available", "token": "..."}
```

The other types are `unavailable` and, at a refusal, `available_on_other_model`. Because new types can be added, code should check for `available` specifically.